**Q: I thought adding the beta header was all it took to opt in to a Claude API beta. I'm sending `anthropic-beta: webhooks-2026-10-07` to `GET /v1/organizations/webhooks` and still get a 404. What am I missing?**

For organization webhook endpoints, the header is required but isn't enough by itself. Anthropic turns the feature on for each organization individually. Until it is on for yours, requests to `GET /v1/organizations/webhooks` return `404`, even with the `webhooks-2026-10-07` beta header set correctly. A request that omits the header gets the same `404`, so the status code alone won't tell you which problem you have. Also keep in mind that this beta is not available to organizations with HIPAA readiness enabled.